Four events mark the life of a screen share in a Windows app built on the Zoom Video SDK: the share begins, is temporarily paused, resumes after a pause, or ends. These correspond to `ZoomVideoSDKShareStatus_Start`, `ZoomVideoSDKShareStatus_Pause`, `ZoomVideoSDKShareStatus_Resume` and `ZoomVideoSDKShareStatus_Stop`, and the video-sdk skill of the Zoom plugin recommends that an app cover every one. The current status is read from the share action, the object representing one share stream, which the SDK passes to the `onUserShareStatusChanged` callback.

```cpp
ZoomVideoSDKShareStatus status = pShareAction->getShareStatus();
```